`NotImplementedError` greets the developer of a wedding-planning assistant who pastes in Anthropic's Python code for renewing each venue's Claude credentials.

The code is the full refresh sample for Linked billing in Claude Platform OAuth (a Beta Service), and two functions are placeholders:

```python
def load_tokens(connection_id: str) -> ConnectionTokens:
    raise NotImplementedError("Read the tokens from your secret store.")

def save_tokens(connection_id: str, tokens: ConnectionTokens) -> None:
    raise NotImplementedError("Write the tokens to your secret store.")
```

`ConnectionTokens` is the sample's record of a customer's tokens and expiry times. The developer writes both functions for their own secret store. They are `loadTokens()` and `saveTokens()` in TypeScript, Go, Java and PHP, and `LoadTokens()` and `SaveTokens()` in C#.

More work remains. The sample reports a `429` or a `503` refusal as an error, so waiting and resending is the developer's job. So are pausing other customers' refreshes on every replica after a lost refresh and adding a lock that all replicas share.